A network administrator at a manufacturer runs GitLab on the company's own servers behind a firewall. The owner of their Claude Enterprise plan wants to sync plugins from it as an organization plugin marketplace, but the connection test stops at Reach host with "GitLab didn't respond in time."

Claude has to reach a self-managed GitLab instance from outside. The instance must be reachable from the public internet over HTTPS, and the firewall must allow Anthropic's outbound IP addresses. The administrator checks the same two things for "The hostname couldn't be resolved," for "The connection was refused," and for a generic error when adding the marketplace.

One message points elsewhere. "A secure connection couldn't be established" usually means that the CA certificate is missing or wrong.